**What is the Apollo.io entry in the Claude marketplace supposed to do?**

Apollo.io appears in the Claude marketplace as a connector for three jobs: finding leads by hiring and funding signals, enriching contacts, and managing outreach sequences. Enriching a contact means filling in missing details about a person, such as a work email, and a sequence is a multi-step series of outreach emails. The listing describes Apollo as "a B2B sales intelligence and sales engagement platform connected to Claude," where B2B means business-to-business. Its tagline reads "Find leads by hiring and funding signals, enrich contacts, and manage outreach sequences."